A customer-managed encryption key (CMEK), your own key that wraps the data keys Anthropic uses for stored data, does not have to be located in the United States. On Claude Platform and Claude Enterprise, however, Anthropic carries out all encryption operations in US regions. Placing the key in a non-US region is permitted and costs some latency.